Ingrid, a backend developer who uses direnv, edits her environment files in the middle of a Claude Code session and then restarts the session so that the new values take effect.

A hook, which is a command that Claude Code runs at a lifecycle event, removes the restart. `FileChanged` fires when a watched file changes on disk, and its `matcher` field specifies which filenames to watch, separated by `|`:

```json
{
  "hooks": {
    "FileChanged": [
      {
        "matcher": ".envrc|.env",
        "hooks": [
          { "type": "command", "command": "direnv export bash > \"$CLAUDE_ENV_FILE\"" }
        ]
      }
    ]
  }
}
```

This watches `.envrc` and `.env` in the working directory. Claude Code runs `CLAUDE_ENV_FILE` as a preamble before each Bash command. When it builds the watch list, it splits the matcher into literal filenames and doesn't evaluate it as a regex.